**Q: After upgrading the Anthropic Python SDK to v1, a branch guarded by `isinstance(obj, anthropic.Stream)` never runs for my `client.messages.stream()` objects. Bug?**

It's an intended change. `client.messages.stream()` yields a `MessageStream` (or `AsyncMessageStream` on the async client), and those classes stopped inheriting from `Stream` / `AsyncStream` many releases ago. A compatibility shim kept the `isinstance()` check passing with a `DeprecationWarning`. Version 1 removed the shim, so the check now returns `False`. Test for the concrete class:

```python
from anthropic.lib.streaming import MessageStream

if isinstance(obj, MessageStream):
    ...
```

Keep `Stream` only where you really mean a raw stream from `create(stream=True)`.